`BetaToolRunner.streaming()` in Claude's Java SDK supplies a `StreamResponse<BetaRawMessageStreamEvent>` for every turn of the beta tool runner, the helper that runs tools when Claude calls them. Calling `stream.stream()` on one gives access to its events. Close each `StreamResponse` after use; wrapping the loop body in `try (stream)` takes care of that.

```java
for (StreamResponse<BetaRawMessageStreamEvent> stream : runner.streaming()) {
    try (stream) {
        stream.stream().forEach(event -> IO.println("event: " + event));
    }
}
```